A startup founder has room for only a few always-running sales automations and cannot decide which jobs deserve them. He looks for a team that has already narrowed the list.

At OpusClip, an AI video clipping platform, the B2B revenue team builds its own workflows with Claude Code. According to the OpusClip case study on claude.com, the team was actively building toward three proactive agents, that is, agents that act without waiting for a slash command or a scheduled report:

- an agent that triages inbound campaign replies
- a pre-call research agent that prepares a brief ahead of each meeting
- a CSM (customer success manager) account-health watcher

The three fit OpusClip's stated next step of moving from on-demand workflows to ones that flag risks and surface insights continuously. All three were described as in progress.